**Q: There were several files called `ca.crt` floating around our team chat. How do I prove that the one now on our Claude Enterprise MCP tunnel is mine?**

Compare SHA-256 fingerprints. In the directory that holds your `ca.crt`, the certificate authority (CA) file, run this with OpenSSL 3:

```bash
openssl x509 -in ca.crt -noout -fingerprint -sha256 | cut -d= -f2 | tr -d : | tr A-F a-f
```

Ask the Owner to copy the full fingerprint from the row just added on the tunnel's page, and set the two values side by side.

If they differ, the Owner revokes only that new row and adds the file again. Other rows stay untouched, because revoking a CA that is in use makes requests fail.